Some turns of a city-council minutes indexer on Claude Haiku 5.5 are billed at a higher rate than others, always shortly before the conversation gets summarized. The developer never changed the summarization settings.

Those turns have crossed 100,000 prompt tokens, where Claude Haiku 5.5's long context prices apply. Compaction at a token threshold on the Messages API defaults to a 150,000-token trigger, so the prompt can grow well past that line first. In Anthropic's October 21, 2026 test, sessions had 45 requests, a 5,000-token system prompt, and 10,000-token user turns. The default left 15 of the 45 replies and all 3 summaries with prompts over 100,000 tokens.

Lowering the trigger to 90,000 tokens kept every prompt under the line, with the largest at 97,269 tokens. Bigger turns than those tested can overshoot further, so compare the trigger with your own turn size.